# Audit checklist for build scripts: Claude API version 2026-10-21

Build scripts and container files often hold install commands that nobody has read in months. Some of them keep succeeding while fetching Anthropic tooling that predates Claude API version `2026-10-21`. Search your repositories for the four patterns below.

**Pattern 1: `anthropic-cli/cmd/ant@latest`.** This `go install` path for the `ant` CLI goes on delivering the newest v1 release and prints neither an error nor a warning. Version 2.0.0 needs `/v2`:

```bash
go install 'github.com/anthropics/anthropic-cli/v2/cmd/ant@latest'
```

Scripts that use Homebrew or the release downloads need no edit, since those routes are unchanged.

**Pattern 2: `composer update` as the only PHP step.** It never leaves the version constraint that the project already has. To reach version 1.0.0 of the PHP SDK, run:

```bash
composer require "anthropic-ai/sdk"
```

**Pattern 3: `github.com/anthropics/anthropic-sdk-go` with no `/v2` after it.** Go SDK 2.0.0 lives at a new module path. Rewrite each import, including subpackages (`.../anthropic-sdk-go/option` turns into `.../anthropic-sdk-go/v2/option`), and then run:

```bash
go get github.com/anthropics/anthropic-sdk-go/v2
```

**Pattern 4: two copies of `@anthropic-ai/sdk` in a TypeScript project.** Pre-v1 releases of `@anthropic-ai/bedrock-sdk`, `@anthropic-ai/vertex-sdk`, `@anthropic-ai/foundry-sdk`, `@anthropic-ai/aws-sdk` and `@anthropic-ai/google-cloud-sdk` require a core SDK below version 1. With the core at 1.0.0 and one of these left behind, the package manager adds an older copy to satisfy it. Their v1 releases require v1 of the core, so upgrade them together.

**Skip the audit fixes** for any project that calls a model numbered 4.6 or lower on Amazon Bedrock. It keeps its current SDK version until those calls use a Claude 4.7 or later model.